For a language learning app, a developer wants short reading exercises built on fresh news. Having defined custom functions for Claude before, he starts drafting a description and a parameter schema for "search the internet" and wonders which search backend to attach.

Claude's web search tool needs no backend from him, because it is a server tool that Anthropic runs. In Anthropic's minimal example the definition has just a `type` and a `name`, with no `description` or `input_schema`. The Python SDK call uses `model="claude-opus-5-6"` and `max_tokens=4096`:

```python
client = anthropic.Anthropic()
response = client.messages.create(
    model="claude-opus-5-6",
    max_tokens=4096,
    tools=[{"type": "web_search_20260209", "name": "web_search"}],
    messages=[{"role": "user", "content": "What is the latest on the Mars rover?"}],
)
print(response.content)
```

The search runs on Anthropic's infrastructure, and cited results come back in the same response. He swaps in his own topic as the user message.